**How custom visuals differ from Claude's weather and recipe widgets**

Custom visuals, a beta feature of the Claude apps on web and desktop only, are diagrams, charts and interactive elements that don't pull from a fixed data source. That sets them apart from the weather and recipe widgets, which display real-world data. For a custom visual, Claude generates the layout, the logic and the interactivity itself, and all three are specific to the question that the user asked.